The `anthropic-version` header is sent for you by the `ant` CLI and the Anthropic SDKs, and so is your credential. When you use either to set up customer-owned storage on Google Cloud Storage (Enterprise Frontier Safeguards, beta, on Claude Platform), you write neither header. Your part is to set `ANTHROPIC_AUTH_TOKEN` to an `org:admin` access token and unset `ANTHROPIC_API_KEY`. The beta header is different: on workspace requests that set `inference_data_privacy`, you still pass `efs-2026-10-01` yourself.